**Briefing: what to check when reviewing predefined agent lists**

This briefing is for people who review Terraform changes to `anthropic_beta_agent`, the Claude Managed Agents agent resource in the Anthropic Terraform provider (public beta). Under `multiagent.multiagent_20261001`, predefined agents appear in two places: `subagents.enabled.predefined_agents`, for agents spawned as session threads, and `workflows.enabled.predefined_agents`, for agents that a workflow run's plan can use.

**Confirm that the right list was edited.** The two lists are independent of each other. A change that adds an agent under `subagents.enabled` leaves the list under `workflows.enabled` as it was, and the reverse also holds.

**Read null and empty as the same thing.** The workflow list is null by default. A change from null to `[]` still leaves a run's plan with no predefined agents. The list is capped at 20 entries.

**Do not rely on the plan for `self` entries.** An entry in either list can use the optional nested attribute `agent` or `self`. If a `self` entry has been swapped for another agent outside Terraform, that swap is absent from the Terraform plan.

**Watch for reordering.** In the subagents list, an `agent` entry without a `version` stays at the version that was latest when the agent was added. It moves to the latest version once its `id` changes or it shifts to a different position in the list. In the example below, exchanging the two entries would move the writer entry to the latest version:

```terraform
predefined_agents = [
  { self = {} },
  { agent = { id = anthropic_beta_agent.writer.id } }
]
```

Deleting an existing `version` field has a different effect, since the entry keeps its current version.